An unfinished turn in a Claude batch result can be picked up again. Take the assistant content from the paused result and send it in a new request, either through the Message Batches API or synchronously through the Messages API. The signal to look for is `stop_reason: "pause_turn"`, and the method is called the `pause_turn` continuation pattern. When the beta Resumable Messages feature is enabled, use a later batch and include the resumption token.